A robotics lab runs its own Kubernetes cluster in a server room, with no cloud provider behind it, and wants simulation agents sandboxed there. The example configuration that a colleague shared says `platform: gke`, which is clearly wrong for this hardware.

For Anthropic's `cma-sandboxes` Helm chart, which gives each Claude Managed Agents (beta) session a pod, `platform` takes one of three values: `gke` for Google Kubernetes Engine, `eks` for Amazon EKS, and `generic` for any other cluster. The lab uses `generic`.

The install fails if `platform` is missing, and it also fails without `egress.clusterCIDRs` or `egress.cmaServer.public`. A minimal `cma-values.yaml` holds all three:

```yaml
platform: generic
egress:
  clusterCIDRs:
    - 203.0.113.10/32     # your cluster's Kubernetes API endpoint
  cmaServer:
    public: true          # the Claude API has a public address
```

The install guide on GitHub lists other settings that depend on the cluster.